Anthropic's bug-report triage test compared three final-answer instructions on one small agent, using an earlier model, identical tools, and three runs per instruction. The original instruction asked for two lines and cost $0.57 USD per run. A shorter variant asking for one line cost $0.49 USD, and a longer variant asking for a memo with six headed sections cost $1.40 USD. Accuracy against the correct labels fell between 78% and 85% for all three, within run-to-run noise.